**Q: First time trying this! We're a family planning a summer trip, and I've added Novasol to Claude. What do I actually type, and what will I get back?**

Describe the trip in ordinary language. The Novasol plugin's Claude marketplace listing says to tell Claude five things: where you want to go, when, how many guests there are, your budget, and any must-have features. A single message could name the region, give the week you are free, say that four people are coming, set a spending limit and ask for three bedrooms.

In return, the plugin surfaces a ranked carousel of homes that match. For those homes it shows names, locations, prices, review scores, bedroom counts and pet policies, so a family bringing a dog can check the pet policy among the results.